**Memo: what could move the Claude API bill after adopting Claude Opus 4.8**

To: engineering leads. Subject: items to watch following the May 28, 2026 model launch.

**Short prompts became cacheable.** Prompt caching applies only when a prompt meets a minimum length. On Claude Opus 4.8 that minimum was 1,024 tokens, lower than on Claude Opus 4.7. Services whose prompts fell just short before should be checked again.

**Thinking became more selective.** Adaptive thinking, once enabled, led Claude Opus 4.8 to reason only on turns that required it. Compared with Claude Opus 4.7 at the same effort level, fewer thinking tokens were wasted.

**Unset effort meant `high`.** A fair before-and-after comparison holds effort constant. A request to Claude Opus 4.8 with no effort parameter used `high`, whether it came through the Messages API, Claude Code or another surface.

**Thinking can be measured directly.** Since May 27, 2026, Messages API responses have had a breakdown of billed output, with no beta header needed:

```text
usage.output_tokens_details.thinking_tokens
```

The number is the portion of billed output tokens that was extended thinking, not an extra charge to add on top. Services that stream should capture the final `message_delta` event, because no other event included the breakdown.

**One fast mode workload must move.** Fast mode for Claude Opus 4.6 was deprecated on May 28, 2026, with removal approximately 30 days after launch. Owners were directed to fast mode on Claude Opus 4.8 or Claude Opus 4.7. Please list any service still using it and name its target model.